**Q: Could someone show me a complete curl command for creating a Managed Agents memory store on Bedrock? I'm unsure how the authentication part works.**

In the Claude API beta on Amazon Bedrock, curl can sign the request with AWS SigV4 using your AWS credentials:

```bash
curl https://bedrock.$AWS_REGION.amazonaws.com/anthropic/v1/memory_stores \
    -H 'Content-Type: application/json' \
    -H 'anthropic-version: 2026-10-21' \
    -H 'anthropic-beta: managed-agents-2026-04-01' \
    --aws-sigv4 "aws:amz:$AWS_REGION:bedrock" \
    --user "$AWS_ACCESS_KEY_ID:$AWS_SECRET_ACCESS_KEY" \
    -H "x-amz-security-token: $AWS_SESSION_TOKEN" \
    -d '{
          "name": "User Preferences",
          "description": "Per-user preferences and project context."
        }'
```

The `--aws-sigv4` option names your region and the `bedrock` service, `--user` passes the access key ID and secret access key, and the `x-amz-security-token` header carries the session token. This call creates a memory store, a named container for agent memories, called "User Preferences". The 200 response includes the `memstore_...` ID for attaching it to a session.